**A schema tidy-up ships while training plans are in progress**

A running coach app keeps one conversation per athlete for a full marathon season. Its developer strips some nonstandard keywords from the schema of a workout-logging tool, deploys, and sees ongoing Claude Sonnet 5.6 conversations start to fail.

Altering a tool's schema in a running conversation counts as an edit to earlier turns, and on Claude Sonnet 5.6 such edits return errors by default. When the change can't be avoided, send the `thinking-binding-controls-2026-08-01` beta header and use this setting until the conversation ends:

```json
"thinking": {
  "type": "adaptive",
  "block_binding": { "prefix_mismatch_behavior": "drop_block" }
}
```

The API then drops the failing thinking blocks and lists them in the response's top-level `input_transformations` array. It is a stopgap, because dropping blocks can raise output tokens.